**Sequence of a vendor-check run, with its look-back windows**

Anthropic's Legal Productivity Plugin defines vendor-check as a six-step procedure for Claude. The order of events is as follows.

**First, the vendor is identified** from the name the user supplies.

**Second, connected systems are searched.** This is the longest step, and three of its searches carry a time limit.

- In the CLM (Contract Lifecycle Management) system, the targets are active agreements, agreements in negotiation or awaiting signature, amendments and addenda, and expired agreements reaching back 3 years.
- In the CRM (customer relationship management system), Claude retrieves the account's status and relationship type, linked opportunities or deals, and contact information for the vendor's legal or contracts team.
- In email, the window for contract-related messages is the last 6 months; the search also covers negotiation threads and attachments containing an NDA (non-disclosure agreement) or other agreement.
- In document storage, the search is for executed agreements, redlines, drafts and due diligence materials.
- In chat, Claude looks for contract requests involving the vendor, legal questions about it, and relevant team discussions from the last 3 months.

**Third, agreement status is compiled** for every agreement that turned up.

**Fourth comes the gap analysis,** which sets what exists against what might be missing.

**Fifth, a consolidated report is generated.**

**Sixth, missing sources are handled,** so that systems which were not connected are noted for the user.